Two organization-wide Claude Code toggles each leave an "on" record and an "off" record in the Claude Compliance API activity feed, read through `GET /v1/compliance/activities`. If Claude Code Desktop was switched on or off, the record is `org_claude_code_desktop_enabled` or `org_claude_code_desktop_disabled`. If the change was to Claude Code data sharing, the record is `org_claude_code_data_sharing_enabled` or `org_claude_code_data_sharing_disabled`.